# Design note: maintaining a listed plugin and connector

**Context.** Our product has two listings in Anthropic's directory, the catalog of plugins and connectors inside Claude. One is an MCP connector for our remote MCP server. The other is a plugin bundle, a folder in a public GitHub repository whose skills teach Claude how to use that server. Both are managed in the developer portal at claude.ai/directory/manage.

**Decision 1: the tracked branch is the release channel.** A listed plugin needs no resubmission to stay current. Once the first submission is done, we merge to the tracked branch as in any normal release, and the directory picks up every commit. We therefore merge only work that we intend to ship.

**Decision 2: a merge doesn't count as delivered.** The directory scans each commit it picks up, and every plugin bundle version gets automated validation and a security scan. People who have the plugin receive a version once it is published, so our announcements wait for publication.

**Decision 3: each question has one place to look.**

| Question | Where |
| :- | :- |
| How many installs, on which versions? | Plugin **Usage** tab |
| How often does each skill and MCP server run? | Plugin **Usage** tab |
| What are the plugin's error rates? | Plugin **Usage** tab |
| Is the server healthy? | Connector dashboard |
| How much is each tool used? | Connector dashboard |

The **Usage** tab belongs to a published plugin, and the dashboard belongs to a listed connector. After each release we read both, since the plugin's tab doesn't break out server health or usage by tool.